**What do I learn about a session before reading its transcript?**

*Just getting started with the Compliance API and wondering which fields describe the session itself.*

The fields vary by family.

- **Local sessions** (on users' machines): the list and retrieve endpoints give the owner (`user.id` and email address), organization, workspace, `product_surface`, `created_at`, and `updated_at`. They have no `status`.
- **Remote sessions** (in the cloud): the list endpoint gives the owner, organization, status, timestamps, `product_surface`, and `scheduled_task_id`, which identifies the Cowork scheduled task whose run started the session.

Owner, organization, `product_surface`, and time information are common to both. Code that filters on status should apply that filter to remote sessions only.